**Q: How are AI agents changing what employees spend their time on?**

Nine in 10 leaders said that agents were shifting how their teams work, according to the survey that Anthropic and the research firm Material ran for the 2026 State of AI Agents Report. In those leaders' accounts, employees were spending more time on strategic activities, relationship building and skill development rather than on routine execution. The finding reflects reports from a sample of over 500 technical leaders across industries and company sizes. Anthropic published it on December 9, 2025, in "How enterprises are building AI agents in 2026."